**Q: A tool that my plugin registered was dropped from the tool list by Claude Code's sec-default mod. A loop that started earlier still has it in its pool, so it can keep calling it, right?**

It can't. On `tool.call`, `tool.run` and `prompt.submit`, sec-default refuses a call of a registered tool that its `tool.list` handling left out of the engine's newest raise of that event, whoever makes the call. The rule exists for two reasons: a loop can hold an older tool pool, and the registering plugin's own `tool.call` hook answers ahead of the permission check. The model's other calls pass through. sec-default remembers each of them until it is allowed or until the person sends their next prompt.